**Q: I'm new to MCP. How do clients actually connect to a TypeScript server, and which way should I choose?**

They connect through a transport. According to the Node/TypeScript guide in the mcp-builder skill of Anthropic's anthropics/skills repository, v1 of the MCP TypeScript SDK supports two main ones. Streamable HTTP is the one recommended for remote servers, and it suits web services, remote access and multiple clients. The other is stdio, intended for local integrations such as command-line tools, local development and subprocess integration. Pick according to where the server runs and how it is reached. Since you're new, note that this guide is only for projects that already depend on v1 of `@modelcontextprotocol/sdk`, and it directs new servers to the v2 guide.